**Questions and answers about Unblocked's scope and claimed results**

*What does Unblocked reason over?*
Its listing on the Claude marketplace names six areas: a team's code, conversations, issues, docs, product systems and production systems. Unblocked says it reasons across all of them.

*To what end?*
The listing states the goal as letting agents "complete work correctly with less human intervention." The agents in question are coding agents, the AI tools that carry out software development tasks.

*Which services can it draw on?*
Unblocked connects to GitHub, GitLab, Slack, Microsoft Teams, Jira, Linear, Confluence, Notion, Google Drive, Sentry and Datadog. The listing adds "and more" after those names. A team that works in GitLab, Microsoft Teams, Linear and Notion, for example, would find all four among the named connections, as would a team on GitHub, Slack, Jira and Confluence.

*What result does Unblocked claim?*
Unblocked assembles context server-side, before an agent receives it, and says the result is "reliable code that reflects how your team actually builds software." It makes two further claims about how that code gets produced: the code is generated with fewer tokens, and it needs less back-and-forth.

*Whose claims are these?*
The statements about correctness, reduced human intervention, reliability and token use all come from Unblocked's own description of its product on the Claude marketplace.